An agent in Claude Managed Agents sometimes needs to reach an OAuth-protected MCP server as itself, instead of borrowing its developer's identity. The Claude API supports this without asking the developer to generate a secret, keep it somewhere, or rotate it later. The mechanism belongs to agent identity and follows a draft specification named `draft-carleton-workload-authz-grant`. It is called workload authorization grants, abbreviated WAG, and it is in beta for organizations that request access.